**How does an agent in Claude Managed Agents actually get at its memory?**

Through a filesystem. Memory on Claude Managed Agents mounts directly onto a filesystem, which means Claude can work with it using the same bash and code execution capabilities that make it effective at agentic tasks. Anthropic's reasoning for the design comes from its own finding: agents are most effective with memory when it builds on the tools they already use. Memories are therefore files, reachable with the shell and code execution abilities the agent relies on for its other work. Anthropic released this built-in memory in public beta on the Claude Platform.